The response field `diagnostics` carries the outcome of cache diagnostics, the stable Claude API feature that compares a request with an earlier one to explain prompt cache misses. It has three shapes. It can be plain `null`. It can be `{"cache_miss_reason": null}`, which means the comparison was still pending when the response was serialized. Or it can hold a populated `cache_miss_reason` object with a `type`. The first two both involve a null yet mean different things, so client code has to separate them.

```python
diagnostics = response.diagnostics
if diagnostics is None:
    print("diagnostics is null")
elif diagnostics.cache_miss_reason is None:
    print("Comparison still pending.")
else:
    print(diagnostics.cache_miss_reason.type)
```

The snippet uses the Anthropic Python SDK.